Sales-assisted Claude Enterprise plans bill usage monthly in arrears, which means the charge comes after the usage. The organization receives a monthly invoice that reflects its actual consumption during that billing period. Questions about these usage invoices go to the organization's Anthropic account manager.